The `modernize-status` command of the Code Modernization plugin has a fixed answer for a system on which nothing has been done yet. When no modernization artifacts exist, it points the person to the plugin's entry command, with `$system` as the system's name:

```
/code-modernization:modernize $system --source <path to the code>
```

That entry command asks the person what they want to do with the code and then starts preflight, the first stage in the plugin's order.